**Who can let connector users sign up with a Claude account**

A developer needs a remote MCP connector that holds a Verified listing in Claude's Connectors Directory, along with an OAuth app in the Claude Console, before people adding the connector can register using their Claude account. The listing determines whether the connector is in scope, and the OAuth app is the means of setting things up. The feature this unlocks is Claude as a sign-in option for connectors, and it is still in beta.